**Maintainer briefing: tool surface, analysis and memory in `merchant_agent_sdk`**

This briefing covers the package in Anthropic's anthropics/commerce-agents repository that runs the merchant agent on the Claude Agent SDK.

**Tool surface.** The source of truth is `merchant_agent.tools.registry`. All of its contracts but two, `load_skill` and `run_analysis`, are registered by `merchant_tools.py`, and every call executes through `MerchantToolExecutor`. Those tool names are allow-listed with `permission_mode="dontAsk"`. Of the built-in tools, only `Skill` is mounted, except that enabling analysis also mounts `Task` to carry the delegation.

**Analysis.** Turning on `enable_analysis` makes analysis a subagent named `run-analysis`. It works over the read tools in a context of its own, and the analysis budgets set on the config do not govern it.

**Memory and effort.** The toolset returned by `make_options` keeps provenance state for the session, the approval marks and an in-memory `MemoryStore`. For durable memory, the host builds `MerchantToolset(memory_store=...)` directly and assembles options as `agent.py` does. This runtime does not apply memory extraction, so the host calls `toolset.memory`. It does not apply `thinking_mode` either, and effort goes in as `options.effort`.

**Guarding against drift.** Run the suite with:

```bash
pytest merchant-agent/runtime-agent-sdk/tests
```

A scripted client calls the registered tools in-process, so no credentials are required. Two comparisons keep the package in step with the core: the registered tools are checked against `merchant_agent.tools.registry`, and the subagent's tools are checked against `ANALYSIS_READ_TOOLS`.